**Different HTTP settings for just one Claude call**

*My app shares a single `Anthropic` client in Python, and it's set up the way I like. One particular request needs to go through a proxy, though. Can I do that without changing the constructor call for everything?*

Yes. The Anthropic Python SDK lets you customize the HTTP client per request with `with_options()`. Give it an `http_client`, built with `DefaultHttpxClient` so that the SDK's default timeouts and connection limits are preserved, and make the call from there:

```python
from anthropic import Anthropic, DefaultHttpxClient

client = Anthropic()

message = client.with_options(
    http_client=DefaultHttpxClient(proxy="http://my.test.proxy.example.com")
).messages.create(
    model="claude-opus-5-6",
    max_tokens=1024,
    messages=[{"role": "user", "content": "Hello, Claude"}],
)
```

The general pattern is `client.with_options(http_client=DefaultHttpxClient(...))`, with whichever HTTP settings that request requires.